**Drawing a pressable `1: One` tab in a Claude Code mod**

A bracket-free control that displays its hotkey, such as `1: One` in the terminal, suits a row of tabs in a mod's pane. It comes from combining `hotkey: '1'` with `plain: true`. Without `plain`, a control labeled `'Add one'` is drawn as `[ Add one ]`. Both forms call your `onPress` function when pressed, and both are the `Button` element, which works on every Claude Code surface.

```javascript
// draws 1: One
Button({ key: 'tab-one', label: 'One', hotkey: '1', plain: true, onPress: showTabOne })
// draws [ Add one ]
Button({ key: 'more', label: 'Add one', onPress: addOne })
```